**Q: Annual report deadlines are basically static, so why doesn't the entity-compliance skill just reuse a saved schedule for each state?**

They aren't static, and that is the reason for the rule. The entity-compliance skill in Anthropic's claude-for-legal corporate-legal plugin says plainly, "Do not rely on a cached schedule." It names three ways state filing schedules change: some states move from fixed dates to anniversary-based schedules and back, fee structures are revised, and filing categories are reclassified.

So when the tracker is initialised, the skill has Claude confirm each entity's current filing schedule with the registered agent or the relevant Secretary of State. The tracker file, `compliance-tracker.yaml`, records the dates you confirm, and the skill expects you to update them when your registered agent sends reminders.